**Which hands-on examples does Anthropic offer for thinking? I learn faster from working projects than from reference tables.**

Anthropic's Claude Platform documentation has two worked examples for thinking, the work that Claude does before it answers. "Streaming thinking summaries" shows a summary of Claude's thinking as it arrives, and then the answer. "Build an agent that thinks across tool calls" has you build a small inventory agent that reasons between tool calls and keeps its reasoning from one turn to the next.

Choose by what you're making. The first suits an interface where people watch a response come in, and the second suits an agent that uses tools. Thinking is a stable feature on the Claude API, Amazon Bedrock, Claude Platform on AWS, Google Cloud and Microsoft Foundry.